A product manager at a training company is planning a feature around the team's Zoom video library and asks which permissions exist for it. The Zoom plugin for Claude answers this in its classic OAuth scopes reference, in the Zoom Video Management category. Four scope families appear there, where a scope is a named permission an app requests:

- `video_mgmt_channels`: read and write
- `video_mgmt_playlists`: read and write
- `video_mgmt_file`: write only
- `video_mgmt_videos`: read only

Every one of these scopes also has an `:admin` variant, such as `video_mgmt_videos:read:admin`, and each variant lists the same associated APIs as its plain form. For planning, this means no read scope is listed for `video_mgmt_file` and no write scope for `video_mgmt_videos`. The reference lives in `partner-built/zoom-plugin` of Anthropic's knowledge-work-plugins repository.